**I'm scripting a check that looks up the EFS inline IAM policies by name. Can I hardcode those names for every customer?**

Only some of them. The Amazon S3 Terraform setup file for a customer-held bucket under Claude Platform's Enterprise Frontier Safeguards (EFS) gives the media-erasure policy the fixed name `anthropic-media-erasure` and the verify policy the fixed name `anthropic-verify`. Those stay the same whatever the bucket is called.

The transcripts and review policies append the bucket name, so your script has to build them:

```hcl
name = "anthropic-efs-transcripts-${var.bucket_name}"
```

```hcl
name = "anthropic-efs-review-${var.bucket_name}"
```

With a bucket named `example-bucket`, you would look for `anthropic-efs-transcripts-example-bucket` on the transcripts role and `anthropic-efs-review-example-bucket` on the review role.